While reviewing a pull request, Jonas notices that his team's automatic Claude Code scripts are written inconsistently: some put quotes around the stand-in for the project folder, others leave it bare. He wants one convention for the contributing guide.

Claude Code hooks have a recommendation for commands that use a path placeholder, meaning `${CLAUDE_PROJECT_DIR}`, `${CLAUDE_PLUGIN_ROOT}` or `${CLAUDE_PLUGIN_DATA}`. A hook's command can be written in exec form or in shell form, and exec form is the preferred one for any hook that references such a placeholder. Where a hook stays in shell form, every placeholder in it should be wrapped in double quotes, as in this YAML:

```yaml
- type: command
  command: '"${CLAUDE_PROJECT_DIR}"/scripts/security-check.sh'
```

Jonas's guide gets two rules: choose exec form first, and double-quote each placeholder otherwise.